**Questions and answers: the Greptile listing on the claude.com marketplace**

*What is Greptile?*
It is a code review agent powered by AI. The claude.com plugin marketplace offers it as a plugin for use from Claude Code.

*Which platforms does it work with?*
Greptile integrates with both GitHub and GitLab.

*What is required before using the plugin?*
A Greptile API key has to be set up first. Once that is done, the plugin is used by writing prompts in plain language in Claude Code.

*What do those prompts look like?*
The listing suggests four: "list my open pull requests", "show me the Greptile review for PR #42", "search for comments about error handling" and "trigger a new code review on my current branch". PR is short for pull request, a proposed code change submitted for review. Three of these examples retrieve existing information, while the fourth starts a new review.

*Can a team bring its own conventions?*
Yes. The plugin lets users define custom coding standards and patterns for their organization, and it lets them manage those standards and patterns too.

*How many installs did the plugin have?*
The install count shown on the Greptile marketplace listing was 56,611.